**The signing secret and the rule for unsigned traffic**

A signing secret is a precondition for enabling Inference hooks (Claude Enterprise only), and once an organization has one, Anthropic signs every request to its AI security server, the connection test included. The server, which returns allow or deny verdicts, should therefore reject anything unsigned. A single exception covers organizations that enabled the feature before the secret was required. Their requests stay unsigned until the administrator generates a secret, and the server accepts unsigned requests only up to the point where the administrator confirms that the secret exists.